Loomi Connect, the Claude marketplace plugin for Bloomreach, has write tools that create and update Bloomreach Marketing campaigns and scenarios. These are written only as drafts, and nothing goes live until it is activated in the Bloomreach UI. The write tools can also manage related Marketing objects, such as filters and catalog items, where that is permitted.